**Hiding the `/doctor` command in Claude Code**

An administrator who turns off Claude Code's bundled skills will find that people can still type `/doctor`. This is expected: with `"disableBundledSkills": true` in a settings file, `/doctor` is treated like the built-in commands, which remain available to type. When the goal is to hide `/doctor` itself, that setting is the wrong tool, and the one to set instead is `DISABLE_DOCTOR_COMMAND`.